The bucket policy of an Enterprise Frontier Safeguards (EFS, in beta) Amazon S3 bucket blocks permanent version deletes only under `slab/`, through `NobodyHardDeletesSlabVersions`, and has no comparable statement for other prefixes. Elsewhere, certain roles can delete permanently. The media-erasure role can do so for object versions under `media/`. The transcripts and review roles can do so for Transcripts, Safety Cases, summaries, and Safety Notices, but they can't permanently delete your team's responses.